Caching a document search result, or reshaping what a tool produced, requires reaching the result before it is sent back to Claude. Whether you can edit the `tool_result` block directly depends on which Claude API SDK you use. In Python and TypeScript you can, for instance to add `cache_control` and turn on prompt caching for that result. In C# and Go, no hook exposes the block. The capability belongs to the SDK tool runner, which is in beta, and is known as modifying tool results.